**There's a text file sitting next to my Go program, and I'd love to get it stored on Anthropic's side so Claude requests can refer to it. What are the steps?**

You want the Files API, and three steps cover it in the Claude API Go SDK: open the file, defer closing it, and upload it.

```go
f, _ := os.Open("./upload_me.txt")
defer f.Close()

meta, err := client.Files.Upload(ctx, anthropic.FileUploadParams{
    File: anthropic.File(f, "upload_me.txt", "text/plain"),
})
```

`anthropic.File` pairs the opened file with a filename and a content type. `Upload` returns the file's metadata in `meta` along with an error in `err`, and `meta.ID` is the `file_id` that later message requests reference. The Files API is out of beta, so the call carries no beta header; use SDK 1.65.0 or later.